**Streaming beta and non-beta requests from one function**

A single Python function may have to send ordinary Claude API requests as well as ones that opt into a beta, for instance fast mode on Claude Opus 5.5 with `betas=["fast-mode-2026-02-01"]`. The streaming call is written once, and only the object it is called on changes, depending on whether the `betas` key is present:

```python
api = client.beta.messages if "betas" in request else client.messages
with api.stream(**request) as stream:
    ...
```

This is the pattern in the Claude Cookbook's latency optimization notebook. In the Anthropic Python SDK, the ordinary route is `client.messages` and the route for beta requests is `client.beta.messages`.